Bedtime stories from a children's reading app always open with "Once upon a time," because the code, written for Claude Opus 4.5, types those words into the model's side of the conversation and lets it continue.

That technique is prefill: the `messages` list (`Messages` in C# and Go) ends with an assistant turn the developer has already started. Claude Opus 5.6 doesn't allow it, and a Messages API request built that way can return a 400 error, whichever model the code started from.

The fix is to delete the trailing assistant turn so the request no longer ends with one. In this Python version, the developer states the wish in the user message:

```python
client.messages.create(
    model="claude-opus-5-6",
    max_tokens=4096,
    messages=[
        {
            "role": "user",
            "content": "Tell a story about a shy owl. Begin with 'Once upon a time'.",
        }
    ],
)
```